**When more words stop helping**

Content keeps being added for one feature of a Claude-powered app, and its eval results have stayed flat for three rounds. That count is the signal to stop writing and diagnose. The grader might be responsible for the failure, the harness might be, or the problem might be structural. Continuing to add material for the feature without first asking which of these applies is the hill-climbing failure mode called grinding content at a wall.